**Which values go in `cma-server-values.yaml` to enable the egress gateway, and where does the proxy IP come from?**

For self-hosted Claude Managed Agents on Kubernetes, you pick the address for the gateway (`cma-egress`) yourself: a free IPv4 address in the cluster's Service range. The `CLUSTER-IP` column of `kubectl get svc -A` shows addresses from that range. Pair your choice with port 3128, enable the gateway, and list the allowed hosts:

```yaml
egressGateway:
  enabled: true
  proxyAddress: 34.118.224.53:3128
server:
  config:
    egress:
      allowed_hostnames:
        - api.github.com
```

Merge these lines into an existing `server` block if the file has one. Then apply the server's side:

```bash
helm upgrade cma-server kubernetes/server/chart --namespace cma-server -f cma-server-values.yaml --wait
```